**Model IDs for per-message effort, by family**

Per-message effort, the beta that sets a new effort level through a `system` message, works with ten Claude model IDs:

- Fable: `claude-fable-5-2`, `claude-fable-5-1`
- Mythos: `claude-mythos-5-2`, `claude-mythos-5-1`
- Opus: `claude-opus-5-6`, `claude-opus-5-5`, `claude-opus-5`
- Sonnet: `claude-sonnet-5-6`, `claude-sonnet-5-5`
- Haiku: `claude-haiku-5-5`

Claude Fable 5 is an example of a model without support. The Claude API offers the beta on all ten, while some cloud platforms offer it on fewer.